**Q: Isn't MCP just a new name for Claude's tool use?**

No, though this is a common misconception. Model Context Protocol (MCP) and tool use are complementary concepts that describe different things. MCP servers provide tool schemas and functions that have already been defined for you. Tool use is about how Claude actually calls those tools. In a GitHub integration, the MCP Server supplies a ready-made tool such as `get_repos`, with its schema and its function, and tool use covers Claude calling it. One concerns where the tools come from, and the other concerns the act of calling them, so the two work together.